**Q: If I have Claude animate a Webflow page, I suppose the only way to tweak the animation afterward is to keep prompting. Correct?**

That isn't correct. The Webflow plugin for Claude can add motion and interactivity to a page from a prompt, and you can then fine-tune the result yourself on a visual timeline. The work splits into two stages: the agent puts the motion in place, and you adjust it by hand on the timeline. This matches how the plugin treats other work, since anything an agent builds through Webflow MCP, the connection between Claude and Webflow, opens in Webflow's visual editor for review and adjustment before publishing.